**Q: First time scripting a plugin release for Claude Enterprise. Is it really just one upload call, or am I missing steps around it?**

Plan on three calls to the Plugins API. Read the plugin first and save `latest_version_id`, since you need that value to work out whether a failed upload was stored. Then upload. Finally, read the plugin again: your build is being served only if `served_version_id` equals the `id` that the upload returned. With the Python SDK:

```python
client = anthropic.Anthropic()
plugin_id = "plugin_01Hq3vX8kZcN2mB7pR4tY9wL"

previous_latest = client.organization.plugins.retrieve(plugin_id).latest_version_id

with open("dist/sales-toolkit.zip", "rb") as archive:
    version = client.organization.plugins.versions.create(plugin_id, files=[archive])

plugin = client.organization.plugins.retrieve(plugin_id)
print(plugin.served_version_id == version.id)
```

Your Enterprise Admin API key needs `read:plugins` for the reads and `write:plugins` for the upload.